**Manual mode as a workaround for Auto mode review failures**

**Manual** mode, chosen for new sessions, can stop the failures that occur in Claude Desktop on third-party (3P) when an LLM gateway or its provider rejects requests for the provider's Auto mode review. It doesn't work in every case. In the Claude tab on Claude Desktop 19.28495.1 or later it may not help, because **Manual** mode asks for the review too. After the built-in safety check ends, new **Manual** sessions also ask for the review when Claude can act in a browser or the preview pane.